Anthropic's `cma-sandboxes` chart is a Helm package, published together with its images, that brings the one-sandbox-per-session setup of Claude Managed Agents (beta) to a Kubernetes cluster you operate. It includes a dispatcher, the component that polls the environment's work queue and assigns every session a pod of its own. Supported targets are Google Kubernetes Engine (GKE), Amazon EKS, and other clusters.